**The organization is already connected. Now what?**

*Linking a customer with Claude Platform OAuth linked billing (beta) returned `user_profile_already_linked` and "This organization already has an active connection". How do I get them billing?*

Open the User profiles page at platform.claude.com/customers/user-profiles and search for another profile belonging to this customer that shows as **Linked**. Confirm with the customer that the linked organization is theirs.

If such a profile exists, you can simply bill the customer through it. Alternatively, unlink it and send the customer to approve again with the profile that was refused.

If none of this customer's profiles is linked, the person might have picked an organization belonging to another of your customers. Have them approve again, and ask them to check which organization they select.